A bakery's production planner runs one conversation from the first dough to the last delivery. Its developer wants the history condensed at the shift handover and never in the middle of an oven schedule.

The deciding question is who controls the timing of compaction, the replacement of older turns with a summary. With the Claude API there are three answers:

- **Compaction on demand (beta):** the developer decides, by sending a request.
- **Compaction at a token threshold (beta):** the API decides, acting when input tokens reach the trigger that the developer has set.
- **A self-built summarizer:** the developer decides, in their own code.

A token count knows nothing about shift changes, so the threshold kind does not suit this goal. Compaction on demand gives the bakery app control over the moment while Claude still writes the summary on the server.